Specific numbers should take the place of "some", "many" and "several" in investment banking materials, and a superlative such as "best-in-class" needs supporting data behind it. Vague quantifiers and superlatives without evidence are both on the list of language patterns to avoid in the IB Terminology Reference, which is part of the ib-check-deck skill in the pitch-agent plugin of Anthropic's anthropics/financial-services repository.